**Walkthrough: the code that runs after Alice connects Slack (Claude Managed Agents, PHP)**

Alice, user `usr_abc123` in your application, has just authorised Slack, and your backend holds her tokens. Your agent in Claude Managed Agents (beta) already declares Slack's MCP server, with no auth on the declaration. What remains is to put her tokens in a vault, which stores MCP server credentials, and to attach that vault to her session.

First comes the vault. `metadata` records your own ID for Alice, and the vault returns with an ID such as `vlt_01ABC...`.

```php
$vault = $client->beta->vaults->create(
    displayName: 'Alice',
    metadata: ['external_user_id' => 'usr_abc123'],
);
```

Next is the credential. Notice that `vaultID` and `displayName`, being method arguments in the Anthropic PHP SDK, are camelCase, while `mcp_server_url`, `access_token` and `expires_at`, being keys of the `auth` array, are snake_case.

```php
$credential = $client->beta->vaults->credentials->create(
    vaultID: $vault->id,
    displayName: "Alice's Slack",
    auth: [
        'type' => 'mcp_oauth',
        'mcp_server_url' => 'https://mcp.slack.com/mcp',
        'access_token' => 'xoxp-...',
        'expires_at' => '2026-04-15T00:00:00Z',
        'refresh' => [
            'token_endpoint' => 'https://slack.com/api/oauth.v2.access',
            'client_id' => '1234567890.0987654321',
            'scope' => 'channels:read chat:write',
            'refresh_token' => 'xoxe-1-...',
            'token_endpoint_auth' => [
                'type' => 'client_secret_post',
                'client_secret' => 'abc123...',
            ],
        ],
    ],
);
```

The type `mcp_oauth` marks this as an OAuth credential for an MCP server. Its top level states the server URL, the access token and the expiry time, followed by the `refresh` block.

Finally, the session picks up the vault through `vaultIDs`, an array of vault IDs:

```php
$session = $client->beta->sessions->create(
    agent: $agent->id,
    environmentID: $environment->id,
    asyncTools: ['type' => 'enabled'],
    vaultIDs: [$vault->id],
);
```